# Support reply: "Why can't I cache my short prompt on Claude Opus 5.5?"

**The question.** A developer sends the same 380-token instruction block with every request to Claude Opus 5.5 and wants prompt caching to make the repeats cheaper.

**The answer.** That block is too short. Claude Opus 5.5 has a minimum cacheable prompt length of 512 tokens, and 380 falls below it.

Caching matters more with larger repeated content. It has two kinds of charge, a write when content goes into the cache and a read when cached content is used. Here is how 100,000 tokens of reference material are billed on Claude Opus 5.5:

| Operation | Price per million tokens | 100,000 tokens |
| :-- | :-- | :-- |
| Ordinary input | $4 | $0.40 |
| 5-minute cache write | $5 | $0.50 |
| 1-hour cache write | $8 | $0.80 |
| Cache read | $0.20 | $0.02 |

Either write costs more than ordinary input, and a read costs far less. Output is a separate line at $20 per million tokens, and the Batch API takes 50% off input and output.

**If you change models later,** look up the read rate again, because it is a percentage of the base input price and the percentage varies. The $0.20 above is 5% of $4, and 5% is also the rate for Claude Opus 5.6, Claude Sonnet 5.6 and Claude Sonnet 5.5. Four models charge 2.5%: Claude Fable 5.2, Claude Mythos 5.2, Claude Fable 5.1 and Claude Mythos 5.1. For models outside those two groups, the general rate is 10%. The 512-token minimum quoted here is specific to Claude Opus 5.5.